**Open Claude Console** is a button on the Claude page in the Google Cloud console. For Claude Models on Google Cloud (Anthropic managed), the Claude API run by Anthropic and reached through a Google Cloud project, clicking it is how you get into your Anthropic organization. Signing in to that organization with an email address isn't possible.